**Spotting API-made Claude Tag changes by their actor**

If an Activity Feed event for Claude Tag shows an `apikey_` ID matching your Enterprise Admin API key, under an actor of type `api_actor`, it has the form that API calls leave behind. Organizations outside Claude Enterprise cannot make these calls. The interface behind them is the Claude Tag API, which is in beta under the header `experimental-claude-tag-2026-10-21`.